Before approving a budget, a CTO at a mobile carrier asks whether the plan-change assistant will need rebuilding each time a stronger model comes out.

Ali Shazal and Matthew Koen address this in Anthropic's guide to the anatomy of effective commerce agents (September 2, 2026). Most of what they describe, they say, is not about the model. The tools call systems the business already runs. The skills encode procedures it already follows. The evals are, in their words, "your product requirements doc written as tests." The harness, the code around the model, enforces policy the business would enforce for any client.

They expect models to keep improving. When a better one ships, their architecture adopts it "as a config change with an eval sweep," and everything else keeps working. For the carrier, that means changing the configured model and rerunning the evals.